Booking a meeting, posting to chat, drafting or sending an email and editing a CRM record are all actions a seller can hand off by asking, as far as each connector's permissions allow. If the idea for a change comes from the skill rather than from the user, the user sees the proposal and its supporting evidence first. These are the rules for acting in version 2.0 of the Sales plugin from Anthropic's anthropics/knowledge-work-plugins repository.